Spreadsheets had nearly dropped out of use at Mercado Libre, by one executive's account, because everything was automated and dashboards built on Claude were all over the place. She hedged the point with "I'd almost say" and added that the company was redesigning core processes from scratch, AI-first. The remarks, quoted in Anthropic's case study, came from Maria Pia Garcia, Mercado Libre's Strategic Transformation Director.